**Q: We run several PHP services pinned to different SDK versions from September 2026. Which releases picked up the newer models? I assumed Opus 5.5 and Sonnet 5.5 landed together.**

They arrived in separate releases of the Anthropic PHP SDK, six days apart:

| Model ID | SDK version | Release date |
|---|---|---|
| `claude-fable-5-1` | 0.46.0 | 2026-09-01 |
| `claude-mythos-5-1` | 0.46.0 | 2026-09-01 |
| `claude-opus-5-5` | 0.51.0 | 2026-09-22 |
| `claude-sonnet-5-5` | 0.52.0 | 2026-09-28 |

A service on 0.51.0 therefore includes the SDK's support for `claude-opus-5-5` but predates the addition of `claude-sonnet-5-5`. Version 0.52.0 was the first release to cover all four of these models.